**Re-applying an unchanged Claude Desktop configuration**

A pipeline may post the Claude Desktop configuration on every run, even when nobody has edited it since it was read. Such an unedited write leaves the version as it is, with no new one created. To see what the server now holds after any successful write, the pipeline can look at the response body, because a POST to the Admin API's `desktop_config` endpoint returns the stored document.